**Q: My older integration sends the `skills-2025-10-02` beta header to use Skills on the Claude API. Do I still need it, and will my code break if I leave it in?**

You no longer need it, and leaving it in is harmless. Skills are generally available on the Claude API, so they work through the standard Messages call, which is `client.messages.create` in the Python SDK, with no beta header at all.

Requests that still send `skills-2025-10-02` continue to work unchanged, so your existing integration keeps running as it is. For new code, omit the header, attach the Skill through the `skills` list inside `container`, and turn on the code execution tool, which Skills on the API require.